# How to turn off pre-release capabilities in Claude Code for a restrictive gateway

Use this procedure when your LLM gateway or its upstream rejects pre-release `anthropic-beta` header values, or the body fields paired with them, and you can't forward both halves.

**1. Have developers set the variable.**

```bash
export CLAUDE_CODE_DISABLE_EXPERIMENTAL_BETAS=1
```

**2. Confirm what disappears.** Claude Code drops these capabilities, among others, along with their paired beta values:

* Context management and the `context_management` body field
* Beta tool schema fields such as `strict` and `defer_loading`, while `name`, `description`, `input_schema` and `cache_control` stay
* `output_config.format` for structured output, on v2.1.287 or later
* `output_config.task_budget`
* MCP tool search, so every MCP tool loads upfront, unless managed settings keep tool search on

**3. Keep accepting what remains.** The variable doesn't strip every `anthropic-beta` value. Requests can still carry:

* The beta values for extended context, interleaved thinking and effort, which cloud providers also accept
* The top-level `output_config.effort` field
* The adaptive reasoning `thinking` field, which has no beta header
* `role: "system"` entries for mid-conversation system messages
* The OAuth beta value that subscription authentication requires
* Anything developers add through `ANTHROPIC_BETAS` or `CLAUDE_CODE_EXTRA_BODY`
* The beta value and `safeguards` field for auto mode's server-side classifier review, in sessions where the review stays on, such as when `/status` shows **Auto mode server** as `Enabled`

**4. Check for an embedding host.** If a platform that embeds Claude Code sets `CLAUDE_CODE_PROVIDER_MANAGED_BY_HOST`, auto mode sessions on Amazon Bedrock, Google Cloud's Agent Platform, Microsoft Foundry or a Claude apps gateway still ask the server for classifier review. Expect its beta value and `safeguards` field there.